The OpenTelemetry form for Cowork sits under **Monitoring** in the admin console's Data and privacy settings (https://claude.ai/admin-settings/data-privacy-controls). It applies only to sessions in Cowork, the part of Claude Desktop that handles longer agentic work, and not to Code tab sessions. For a Cowork session on the local machine, the desktop app hands the configured collector to Claude Code as `OTEL_*` environment variables. That is why the form takes effect although Claude Code in such a session never fetches admin-console settings.